The timestamp on an automatically ended Security posture attestation may trail the real event, because it marks when the change was recorded. When a person makes the change, the timestamp is the time of the change. In Anthropic's Compliance API that timestamp is `created_at` on an `org_security_control_attestation_updated` activity in the Activity Feed. The `actor` field shows which reading applies: `system_actor` signals an automatic change (`lapsed`, for example), while `user_actor` signals a person's change.